**Q: I love that Claude Code stopped flickering after I ran `/tui fullscreen`, but my terminal's normal drag-to-select feels different now. Do I have to give up the smooth rendering to get my mouse back?**

No. Fullscreen rendering, a research preview in the Claude Code CLI, captures mouse events and handles them inside Claude Code. That is why dragging now makes an in-app selection in place of the terminal's native click-and-drag selection, and why the mouse wheel scrolls through the conversation. The in-app selection copies to your clipboard when you release the mouse, unless you turn that behavior off.

Mouse capture and the rendering are separable. If capture interferes with your workflow, you can turn mouse capture off and still keep the flicker-free rendering.